A business development team lead wants to see only certain kinds of rep work in a report, such as research on contacts and finished tasks, and he needs to know what kinds can be selected. In Common Room's `commonroom_query_analytics` tool, the choice is made through `filters.repMetrics`. The roi-attribution skill of the Common Room plugin lists five values for it:

- `contactsResearched`
- `recordsActioned`
- `recordsAddedToSep`
- `tasksMarkedDone`
- `tasksDisqualified`

For his report, the relevant values are `contactsResearched` and `tasksMarkedDone`. According to the skill, `filters.repMetrics` belongs with the call shape for action counts and rows, which uses `metrics: ["actions"]` or `["records"]`. Adding it to a per-rep count call errors with "applies only to repAction metrics".